# Claude Code self-hosted environments: the basic model

Claude Code cloud sessions can run on infrastructure that your own organization operates. The feature that allows this is the self-hosted environment, which is in public beta on Team and Enterprise plans. The work is done by *runners*, processes that the organization deploys and that execute the sessions.

The smallest arrangement that works has three parts: one runner, one host and one test session. Building it means moving between two surfaces. On claude.ai you create the environment, check its status and route a session to it. In a terminal on the host you handle everything the runner does. When the exercise is finished, the environment is listed on the **Cloud environments** admin page, the runner is polling for work, and a session is running on your host.

One switch comes before all of this. Someone with the Owner role has to turn on **Allow self-hosted environments** at https://claude.ai/admin-settings/cloud-environments. Until that happens, the page shows no **New** button, so no environment can be created.

The machine that hosts the runner has to be a Linux or macOS host or container. Windows is not a supported runner host, and the way around that is to put the runner in a Linux container. The restriction applies only to the runner. A developer on a Windows workstation is unaffected, because sessions start from claude.ai in a browser.

A single runner with a test session is a starting point. Before real repositories or internal systems are connected, the organization should work through production hardening, which covers security posture, egress control, git credentials and orchestration.